**Diagnosing missing events or a broken rejoin in Zoom Contact Center**

When rejoining fails in a mobile Zoom Contact Center app, the place to look is the deep-link/scheme configuration, where a mismatch is the suspected cause. When no events arrive on switch or end, the listeners are the suspects: they may have been attached too late, or removed incorrectly. The partner-built Zoom plugin in Anthropic's knowledge-work-plugins repository gives these two pairings in the Fast Decision Tree of its Contact Center runbook.